**How do I stream a response from Claude Sonnet 5.5 in Python and still get its thinking as it comes in?**

Open the stream with `client.messages.stream` from the Anthropic Python SDK, pass the thinking settings, and loop over the events, branching on `event.type`. Set `"display": "summarized"`, because Claude Sonnet 5.5 defaults to `"omitted"`, which returns thinking blocks with empty text. The Claude Cookbook's extended thinking example handles four event types: `content_block_start`, `content_block_delta`, `content_block_stop` and `message_stop`.

```python
import anthropic

client = anthropic.Anthropic()

with client.messages.stream(
    model="claude-sonnet-5-5",
    max_tokens=16000,
    thinking={"type": "adaptive", "display": "summarized"},
    output_config={"effort": "xhigh"},
    messages=[{"role": "user", "content": "List every valid ordering of these five talks..."}],
) as stream:
    for event in stream:
        if event.type == "content_block_start":
            ...
        elif event.type == "content_block_delta":
            ...
        elif event.type == "content_block_stop":
            ...
        elif event.type == "message_stop":
            ...
```

Adaptive thinking lets Claude Sonnet 5.5 skip thinking entirely, most likely on easy prompts and at lower effort, so a stream may contain no thinking block.